The Wolfram MCP Server, offered through the Wolfram listing in the Claude Marketplace, integrates two things: Wolfram Language and Wolfram|Alpha. According to that listing, the integration is what lets the server give an AI environment access to curated data and to sophisticated algorithms. The listing describes the result as turning the AI environment into "a rigorous computational powerhouse".